To make an answer grow word by word in a chat window, the server that sits between the client app and Claude must not hold text back until the reply is finished. It forwards every piece of text to the client as soon as that piece comes in from Claude. The Claude API supplies these incremental pieces when a request uses response streaming.